`stream` appears in only one of the two Python classifiers in Anthropic's ticket routing example. The deployment version passes `stream=False` to `client.messages.create()`, while the evaluation version omits the argument. The example is non-streaming because its code parses Claude's whole response at once to extract the summary and the intent. The deployment call, with `DEFAULT_MODEL` set to `"claude-haiku-5-5"` (Claude Haiku 5.5), looks like this:

```python
message = client.messages.create(
    model=DEFAULT_MODEL,
    max_tokens=2048,
    output_config={"effort": "low"},
    messages=[{"role": "user", "content": classification_prompt}],
    stream=False,
)
```